**We snapshot Claude Enterprise cost and usage data into a spreadsheet every week. Can I just append new rows from here on, or is older data affected by the December change?**

Older rows are affected for two months. Starting December 22, 2026, Claude Enterprise cost and usage reports began showing some costs during the month instead of after the month closes. As a result, totals for November and December 2026 can be higher than in reports you saved earlier.

Request both months again and replace your saved rows with the fresh results instead of appending to them. The higher figures aren't new charges; the reports surface those costs earlier than they did before.